**The "allow all edits" answer in VS Code**

"Allow all edits" is one of the answers on Claude Code's permission prompts in VS Code. Version 2.1.336, released December 3, 2026, changed what this answer says so that it states that deletes are allowed too. Before choosing it, keep in mind that the permission is not limited to edits: it also allows deletes.